**I set my tool's permission to Needs approval. I assume that hides its MCP App from Claude's Artifacts page, same as Blocked?**

The two permissions behave differently. Claude can still list an MCP App on the **Artifacts** page when the tool marked as its global entry point is set to **Needs approval**. **Blocked** is the setting that prevents listing, whether the user applied it to the tool or, on Team and Enterprise plans, the organization applied it to the tool or connector.

With **Needs approval**, Claude can ask the user for approval before the app's view opens. Whether it asks can also depend on the conversation's permission setting. If your app is missing, check the other listing conditions.